**Covering the bottom third, or all, of a Zoom camera feed**

An overlay across the bottom third of a Zoom user's camera starts at y 480 and is 1280 wide by 240 high. Covering the whole feed instead means starting at 0, 0 and using `config.media.renderTarget.width` (default 1280) and `config.media.renderTarget.height` (default 720), where `config` is the result of `zoomSdk.config()`. In the partner-built Zoom plugin's Layers API reference, in Anthropic's knowledge-work-plugins repository, both use `zIndex: 2` and the Zoom Apps SDK's `drawWebView`, with camera mode started first:

```javascript
await zoomSdk.runRenderingContext({ view: 'camera' });
await zoomSdk.drawWebView({
  x: 0,
  y: 480,
  width: 1280,
  height: 240,
  zIndex: 2
});
```